A game studio's tools programmer, Aisha, is deciding whether to invent her own folder layout for a Claude Code plugin. Her teammates work on different operating systems, and she wants the layout to hold up for all of them.

The plugin-structure skill's manifest reference, from the plugin-dev plugin, offers four recommendations for component paths, the `plugin.json` entries that locate commands, agents, hooks and MCP servers. The first is to use the defaults when possible, such as `./commands/` and `./hooks/hooks.json`, because this minimizes configuration. The second is to organize logically by grouping related components. If Aisha does adopt custom paths, the reference advises documenting them to explain why a non-standard layout is used. Finally, it recommends testing path resolution on multiple systems, so she should verify that the paths resolve on more than her own machine.